To see a new Claude Tag domain entry's ID and applied defaults, read the response to the create call. It holds `id` (prefix `apr_`), `bundle_id`, `action`, `read_only`, `created_at`, `updated_at`, and `match`, which contains `hosts`, `ports`, `methods`, `path_patterns`, and `condition`. Subdomains are covered with a wildcard host, and path patterns narrow the rule to certain paths. The object's `type` is `bundle_domain`. Domain entries allow or block hosts for a Bundle through the beta Claude Tag API, which only Claude Enterprise organizations can use.